**Code review: "Split our long CLAUDE.md into imports"**

*The change.* A team's checked-in `CLAUDE.md`, the instruction file that Claude Code reads at the start of every session, has grown to 600 lines. The pull request moves most of it into three files and imports them:

```markdown
@docs/architecture.md
@docs/dependencies.md
@docs/frontend-conventions.md
```

*Reviewer comments.*

**The goal is sound.** A CLAUDE.md over 200 lines consumes more context and may reduce adherence, meaning how consistently Claude follows the instructions. There is also a hard ceiling: Claude Code skips a file larger than 4 MiB.

**The split doesn't reach that goal.** These `@path` imports make the content easier to organize, but imported files load together with the CLAUDE.md that imports them. The session starts with the same amount of text in context.

**Move the frontend conventions into a path-scoped rule.** A path-scoped rule is a rules file with `paths:` frontmatter, kept in `.claude/rules/`. Its instructions load only when Claude works with matching files, which suits guidance for one part of the codebase.

**Delete the architecture overview and the dependency list.** Neither is needed in every session, and Claude can derive both from the codebase. The `/doctor` checkup applies the same test when it proposes trims for a checked-in CLAUDE.md: directory layouts, dependency lists, and architecture overviews go, while pitfalls, rationale, and conventions that differ from tool defaults stay.

*Requested changes.* Run `/doctor`, review its proposed trims, and resubmit with one path-scoped rule in place of the three imports.